# Briefing note: who made "AI Fluency for educators" and why

A department head who recommends a course to colleagues may be asked where it came from. This note gives those details for "AI Fluency for educators" on Claude Academy.

**Authorship.** Anthropic created the course in partnership with two professors, Joseph Feller of University College Cork and Rick Dakan of Ringling College of Art and Design. Its basis is The AI Fluency Framework by Dakan and Feller. It also draws on feedback and questions that arose from the earlier course "AI Fluency: Framework & Foundations".

**Support.** Partial support came from the Higher Education Authority in Ireland, by way of the National Forum for the Enhancement of Teaching and Learning.

**Rights.** The notice reads "Copyright 2025 Rick Dakan, Joseph Feller, and Anthropic", and the license of release is CC BY-NC-SA 4.0.

**Audience.** Faculty, instructional designers, and education leaders are the intended participants. The course helps them bring the framework's 4Ds (Delegation, Description, Discernment, Diligence) to their teaching practice, their learning materials, and the design of their courses.

**Purpose.** The course exists to show an educator how the framework applies to that educator's own teaching. Participants learn to work with AI as a thinking partner toward three ends: enhanced course design, coherent learning materials, and authentic assessments. They do so while serving as a model of responsible AI collaboration for their students.